Output tokens per second and time to first token are two different measures of speed, and a developer tuning a Claude API application should know which one a feature improves. For fast mode, `https://platform.claude.com/docs/en/build-with-claude/fast-mode.md` states what gets faster. A check before adoption should include model support and any beta header for that model, platform availability, access, price and rate limits. It should also cover incompatible combinations, the interaction with prompt caching and the fallback pattern.